Seat assignment for `POST /v1/organizations/invites` is automatic when a Claude Enterprise plan has a finite seat pool. The Admin API takes a seat from the lowest tier that still has availability, and the request has no parameter for choosing another tier. It also never purchases a seat. With none free, the call fails with a 400, and the remedy is to add seats through the organization's plan management and send the request again.